Consider a Rust request to the Claude API that sets `.fallbacks(BetaFallbacksParam::Default)` for server-side refusal fallbacks and nothing more. It is incomplete: the beta Rust SDK does not attach a beta header just because a beta field has a value. The same holds for other beta fields. The missing piece is a call to `add_beta()` with the feature's beta name.

```rust
use anthropic::types::beta::messages::{BetaFallbacksParam, BetaMessageParam, MessageCreateParams};

let params = MessageCreateParams::new("claude-opus-5-6", [BetaMessageParam::user("Hello")], 16000)
    .add_beta("server-side-fallback-2026-07-01")
    .fallbacks(BetaFallbacksParam::Default);
```